# Postmortem: confusing stream traces in a Go chat service

**Background.** A chat backend uses the Anthropic Go SDK to stream replies from Claude and exports OpenTelemetry spans (records of individual operations) to an observability platform. After launch, the team investigated three oddities and one open question.

**Spans that never ended.** When a user left mid-reply, the handler stopped reading and returned. A stream's `anthropic.messages.create` span ends only once the code has read the whole stream or closed it, and these streams met neither condition. The handler now closes every stream that it abandons early.

**Rendering spans outside the request.** The handler started a span for each piece of text it rendered, and the team expected those under the SDK span. Spans started while reading a stream are siblings of the SDK span. The fix was a handler span that encloses the call and the read loop together, which groups everything for one reply.

**Requests counted twice.** With API tracing also enabled, every request showed up two times. A request's SDK span and its Claude API span share a name, so the dashboard now separates them by span kind; `service.name` works too. The team also confirmed that no other library traced the SDK. Had one done so, one of the two would have been turned off.

**Will replies be recorded?** The team plans to enable content mode, which includes prompts and responses in spans (the default is `metadata_only`). For streams, the span holds the model response only when the stream is read with `messages.stream()`, named `Messages.NewStreaming()` in Go. Sibling services need `messages().createStreaming()` in Java, `Messages.CreateStreaming()` in C#, `messages->createStream()` in PHP, and `create_stream(params).accumulate()` in Rust.